**Q: 403 from the Claude Tag bundle repos endpoint. Where do I find the actual reason?**

Read the response body. For Get Bundle Repositories, the beta Claude API endpoint at `GET /v1/organizations/claude_tag/bundles/{bundle_id}/repositories`, the specific error code is the value at `error.details.error_code`, that is, the `error_code` field inside `details` inside `error`. The endpoint's own codes are `api_key_scope_missing`, `claude_tag_writes_not_enabled`, `compliance_configuration_restricted` and `organization_level_scoped_api_key_required`, and each of them comes with HTTP status 403.

Those four are not the only possible failures. Like any method of the Claude API, this endpoint can also return the API's general HTTP errors, so leave a fallback branch in your code for them.